**What `max_turns=2` does in a test-fixing session**

`max_turns=2` limits a Claude Agent SDK run to two turns, a turn being one pass through the agent loop.

```
max_turns=2
```

Consider a session for "Fix the failing tests in auth.ts" in which turn 1 runs the tests, turn 2 reads the files and turn 3 edits the code. With this setting, the loop stops before the edit step, so the fix is never applied. The option is written `max_turns` / `maxTurns` across the Python and TypeScript SDKs.